**Q: How long can a Claude Tag Bundle's description be, and will the API keep my spacing?**

The limit is 2,000 bytes, measured in UTF-8, so text with multi-byte characters reaches it in fewer than 2,000 characters. In the Claude API's beta Update Bundle endpoint, `POST /v1/organizations/claude_tag/bundles/{bundle_id}`, `description` is an optional string or null that says what the Bundle is for. A Bundle is a named set of access that Claude can use in a Slack channel or workspace.

Leading and trailing white space is removed from the value. Null or a blank value clears the description, while omitting the field leaves it unchanged.

```json
{"description": "Repositories and Plugins for the release channel"}
```